**Q: What fields go into a report spec in the Small Business plugin's report-builder skill?**

A: Five. Anthropic's report-builder skill resolves an owner's loose description, such as "every Monday, sales by location versus last year, AR aging, and labor percent," into a spec that follows the format in `reference/report_spec.md`:

- **Metrics:** each one is named, with its formula and source.
- **Grouping:** rows are split by location, product, customer, channel, or rep.
- **Comparison:** figures are set against the prior period, last year, or a target.
- **Period:** this is the window each run covers.
- **Cadence:** the report is one-off, weekly, monthly, or quarterly.

Period and cadence are separate fields: one says what stretch of time a run covers, and the other says how often it runs.